# Questions a team lead asks before approving a Claude API speed test

An engineer wants to use Claude Code to time a change to a streaming chat assistant built on the Claude API. The goal is a shorter whole-task time. These are the lead's questions and the answers that a sound plan gives.

**"Is measuring free?"**
No. Timing a change sends real requests to the Claude API, and they cost real money.

**"Can we know the bill in advance?"**
Approximately. The application's logs or its code supply token counts, and current Claude API pricing turns those counts into an expected cost. That estimate is what the lead approves.

**"Will the test use our application's credential?"**
Only a check can confirm it. A shell inside Claude Code may carry the credential variable and base URL that belong to Claude Code itself. The engineer compares what the run will use with the application's own config or code and states both before starting.

**"What if the faster version answers worse?"**
That can happen, since a latency change can alter answers. The project's eval, its scored test set, decides. By default the new score must be no worse than today's, within the noise between runs. If the lead agrees that some quality may be traded for speed, the lead can name a minimum score. With no number given, the eval's passing score is the minimum.

**"Our users watch the reply stream in. Could that start later even when the task ends sooner?"**
Yes. A change aimed at one wait can push another in the wrong direction, and time to first visible output is an example. Unless the team sets a different limit, a candidate must leave that second wait no worse than it is today.